The prefix check is a Claude API test of whether anything before a thinking block has changed since the model produced that block. It covers the `system` prompt, the `tools` and every earlier message. On Claude Fable 5.2, a request that fails it receives a 400 error. For that reason, a developer migrating from Claude Fable 5.1 whose own code builds the `messages` array should find out whether that code edits history. The way to do so is to run the prefix check test given in the Claude Fable 5.2 and Claude Mythos 5.2 migration guide.